A corporate strategy lead learns on Monday morning that leadership wants a summary of a rival company by the afternoon. Gathering the material by hand would use up the whole day. Anthropic's October 28, 2026 article on IDC gives this as an illustrative use of IDC Quanta, IDC's technology intelligence platform, inside Claude. The strategy lead asks Claude for a competitor brief. Claude returns four things about the competitor: its positioning, its market share, its product capabilities and its recent acquisitions, all cited to IDC's research. The article says that a job which used to take a day's worth of research is complete in minutes. The case is offered as an example of the questions users tend to ask, which vary by role.